**My project isn't in git, so I figure `/batch` in Claude Code is off the table. Right?**

Not necessarily. `/batch`, the bundled skill that splits a large codebase change into independent units, runs each unit's background subagent in an isolated worktree, so it needs a way to get those worktrees. A git repository is one way. The alternative is a `WorktreeCreate` hook that creates the worktrees.

For a project outside a git repository, both of these must be true: you have a `WorktreeCreate` hook that creates the worktrees, and you're running Claude Code v2.1.281 or later. With neither a git repository nor that hook, the requirements for `/batch` aren't met.